The Bitly plugin for Claude includes six user, organization and group tools: `get_user`, `get_organizations`, `get_groups`, `get_group_details`, `get_group_short_links` and `get_group_short_links_sorted`. Each of the six identifiers starts with `get_`. The plugin's Claude marketplace listing names organizational management as one of the areas its tools span, next to link creation and analytics.